**I'm new to managing our plan, so apologies if this is basic. Claude Tag now reads the entire Slack channel before deciding whether to reply. Won't all that extra reading eat into our usage or spend limits?**

According to Anthropic's changelog entry of August 13, 2026, it did not at that time. The entry states: "The extra context doesn't currently count toward usage or spend limits on any plan." The extra context comes from the beta update announced that day, in which Claude Tag began using the whole channel, its memory, and standing instructions instead of judging each Slack message alone. The word "currently" matters, since the statement describes the position as of August 13, 2026.